**Q: Is there a place to enter my `sk-ant-api03-...` key so the `ant` CLI for the Claude API will use it? And where do these keys come from?**

A: Put the key in the `ANTHROPIC_API_KEY` environment variable, and `ant` reads it from there. Keys are issued in the Claude Console at https://platform.claude.com/keys/api-keys.

```bash
export ANTHROPIC_API_KEY=sk-ant-api03-...
```

Check what kind of key you have. A personal or service account key that is scoped to the organization needs one more input: the workspace to run the command in. Supply it as a `wrkspc_...` ID, either in `ANTHROPIC_WORKSPACE_ID`, which the CLI reads automatically, or with the `--workspace-id` flag. To confirm that the key was picked up, run `ant auth status`, which prints the credential source that the CLI selected.